**`persistSession` (TypeScript Agent SDK)**

`persistSession` is a boolean `query()` option in the TypeScript Agent SDK with a default of `true`. Setting it to `false` tells Claude Code not to write a transcript to disk, and the consequence is that the session cannot be resumed later. The option does not eliminate disk writes altogether: some session files are still saved even when it is `false`.

```typescript
const options = { persistSession: false };
```